A support engineer is helping a teammate whose Claude Code install predates v2.1.268. Each attempt to start a cloud session from a local repository reports a temporary failure of the Claude GitHub App check. The teammate has retried all morning and installed the app as suggested, with no change.

The real cause may be that no GitHub account is connected to the Claude account, or that the connection expired. Before v2.1.268, Claude Code reported that condition as a temporary failure of the app check and suggested retrying or installing the app. Neither step connects a GitHub account. From v2.1.268, the message reads `GitHub isn't connected to your Claude account, so this repository can't be cloned in the cloud.` The fix is to run `/web-setup` or connect at https://claude.ai/connect-github, then rerun the command a minute later.